Before applying Anthropic's published Claude Managed Agents rates to a cost forecast, confirm where the sessions will run. Partner-operated cloud platforms generally do not offer Managed Agents at all. One of them does, and on it AWS issues the charges for sessions, so Anthropic's listed rates say nothing about the price. That platform is Amazon Bedrock.